The maintainer of a large web application wants Claude to update several hundred source files to a new internal logging style. Today the code lives in a checkout on her laptop, and a prototype script reads files from disk and sends them through the Messages API. She is weighing a move to Claude Managed Agents and wants to know what she would take on.

Two trade-offs matter compared with staying on the Messages API. The first concerns inputs: with Managed Agents, files must be uploaded or a GitHub repository must be mounted. Her code is already on GitHub, so mounting the repository is the natural route, while a folder of loose spreadsheets would need uploading.

The second is maturity, because Managed Agents is in beta. She should decide whether a beta product suits this migration before rewriting the script.